Cheaper calls were the whole aim of reworking a real-time sports-commentary feature, and the new version does cost less. On the overview graph, however, the expensive original is coloured like the winner.

This is one of two rendering bugs to look for on the Summary chart of the claude-api skill's full eval viewer, the `report.html` produced by `build-report.mjs`. Latency, cost and error rate are lower-is-better metrics and should read that way. A chart or colour scale that implies higher-is-better for one of them leaves the reader with a backwards first impression.

The other bug sits on the y-axis. Ticks should be short, readable numbers, and one like `6.838607594936709` means that a formatter is missing. The developer checks for both before sharing the file, fixes whichever appears, and rebuilds the report.